**`IMeetingService::Join` in the Zoom Meeting SDK for Windows**

`Join` is the call that ends the meeting-join sequence shown in the zoom-meeting-sdk-windows skill, part of the partner-built Zoom plugin in anthropics/knowledge-work-plugins. The C++ code first includes `<meeting_service_interface.h>` and obtains an `IMeetingService*` from `CreateMeetingService`. It registers an event listener with `SetEvent`, fills in a `JoinParam`, and only then calls `Join`. The returned `SDKError` is compared with `SDKERR_SUCCESS`, and any other value counts as a failed join.

```cpp
#include <meeting_service_interface.h>

IMeetingService* meetingService = nullptr;

CreateMeetingService(&meetingService);
meetingService->SetEvent(
    new MeetingServiceEventListener(&OnMeetingJoined, &OnMeetingEnds, &OnInMeeting)
);
JoinParam joinParam;
// fill joinParam
SDKError err = meetingService->Join(joinParam);
if (err != SDKERR_SUCCESS) {
    std::wcout << L"Join failed: " << err << std::endl;
    return false;
}
```